**Three inputs behind a US regional Claude call in C#**

Routing, region and credentials each come from a different place when C# code calls Claude Opus 4.6 on Bedrock (`bedrock-runtime`). Setting `Model = "us.anthropic.claude-opus-4-6-v1"` in `MessageCreateParams` chooses the US regional endpoint. The `AWS_REGION` environment variable supplies the region, which `us.` must cover. Credentials arrive through a helper, and an exception is thrown if none are configured:

```csharp
AnthropicBedrockClient client = new(
    await AnthropicBedrockCredentialsHelper.FromEnv()
    ?? throw new InvalidOperationException("AWS credentials not configured.")
);
```

Models numbered 4.6 or lower lack Bedrock support for API version `2026-10-21`, so the SDK version stays pinned. The client type is `Anthropic.Bedrock`'s `AnthropicBedrockClient`.